**What gets added with Superpass**

A freelance photographer who travels for assignments likes to know what an add-on contains before he puts it into the tools he works with. He has found a plugin about passport and ID card chips and wants an inventory of its parts, including any outside address it reaches.

The plugin is Superpass, in the Claude marketplace, and its listing has a "What's included" part with two entries:

- **Superpass**, a connection, described as "Connects to mcp.superpass.me".
- **superpass-passport**, the component that answers where the chip is in a passport or ID card and how to hold an iPhone to read it.

His inventory therefore has two lines. The first gives the address he asked about, mcp.superpass.me. The second names the piece that handles the questions about chips. He can then decide whether to use the listing's "Add to Claude" link.